**Creating a Claude project**

A new Claude project takes three steps to set up: start a new project and give it a name, describe the project and what it should achieve, and confirm creation. A description might read, "I would like to make brand guidelines to write a series of case study blogs for my flower business." The project also has a visibility setting, which is private for personal use or public for team collaboration. Sharing with organization members is available on Claude for Work (Team and Enterprise) plans.